**Reading the `v1,<base64>` values in `webhook-signature`**

`webhook-signature` contains one or more `v1,<base64>` entries separated by spaces. Anthropic sets it on Inference hooks requests to a Claude Enterprise organization's AI security server, the service that returns verdicts. Every entry is an HMAC-SHA256 over this payload:

```
{webhook-id}.{webhook-timestamp}.{raw body bytes}
```

The server computes its own value and accepts the request when any entry matches, comparing in constant time. The body portion must be the bytes exactly as they arrived, taken before JSON parsing or re-encoding.